Claude's tool use is the capability that connects the model to external tools and APIs. When Anthropic announced its general availability for the Claude 3 model family on May 30, 2024, the company described three things it lets Claude do: perform tasks, manipulate data, and provide responses that are more dynamic and more accurate.